**Earlier `thinking` and `redacted_thinking` blocks: who manages them**

`thinking` and `redacted_thinking` blocks already in a conversation are managed either by the fallback mechanism or by you, depending on how a refused Claude request is retried. Server-side fallback and client-side fallback take care of them. In your own retry with a credit token, which redeems fallback credit, send them unchanged, because removal fails the token's match. In your own retry with no token, keeping and removing are both allowed, and keeping is right when the fallback model can read them.